**The Anthropic Rust crate has both `vertex` and `google-cloud` features. Which one do I want? And we may also use Microsoft's platform, so what's that one called?**

It depends on who manages the offering you use. In the Anthropic Rust SDK, which is in beta, Claude Models on Google Cloud (Google managed) uses the `vertex` Cargo feature with the `vertex` module. Claude Models on Google Cloud (Anthropic managed) uses the `google-cloud` feature with the `google_cloud` module. Watch the punctuation there: the feature has a hyphen and the module has an underscore.

Microsoft Foundry uses `foundry` as both its feature name and its module name. Enable a feature with, for example, `cargo add anthropic --features foundry`, and import the matching module from `anthropic::platforms`.